**Sending Auto mode reviews through a gateway to Amazon Bedrock**

Priya maintains the proxy that sits between her logistics company's Claude Desktop users and Amazon Bedrock. She built it on the Converse API, and now the provider never seems to judge the risky actions Claude wants to take.

On an LLM gateway deployment of Claude Desktop, the model provider reviews Claude's actions in Auto mode by default and returns a decision on each one, called a verdict. The Converse API doesn't pass that review through, so Priya has to change how her gateway talks to Bedrock. One option is to send requests in the InvokeModel format, where Bedrock reads beta values from the `anthropic_beta` body field. The other is to send them to an endpoint that implements the Anthropic Messages API, such as Amazon Bedrock Mantle.